# Worked example: diagnosing a Claude Code install on a Linux machine

A developer installs Claude Code on a Linux machine with the standard command:

```bash
curl -fsSL https://claude.ai/install.sh | bash
```

The first attempt ends with `syntax error near unexpected token '<'`. That message means the request for the install script came back as HTML, so bash was handed a web page.

On the next attempt the output is `curl: (56) Failure writing output to destination`. This error, like a `curl: (23)` from the same kind of `curl ... | bash` pipeline, calls for checking connectivity or using an alternative installer. Had the `curl: (23)` appeared while saving an apt signing key (or `install.cmd`), the answer would have been to download into a writable folder.

With the connection sorted out, the installer stops with the single word `Killed`. On Linux the response is to free memory or add swap space. Two other messages about an interrupted install need other handling: `Raw mode is not supported` is fixed by rerunning the installer, and `Installation was killed before it could finish` is fixed according to its exit code.

Later the developer meets `bash: /home/you/.bashrc: Permission denied` and makes that shell config file writable. The zsh equivalent is `zsh: permission denied: /Users/you/.zshrc`. An `EACCES: permission denied` during install would have pointed to the permissions of the install directory.

If the installed binary then refused to start, the wording would again narrow the cause. `Error loading shared library` means the wrong binary variant, `Illegal instruction` an architecture or CPU instruction set mismatch, and `cannot execute binary file: Exec format error` in WSL the WSL1 native-binary regression.